**Q: My all-deferred setup returned a 200 once I added the inline tools header and a `tool_addition` block. So there's no downside, right?**

There is a caching cost. Under the `inline-tools-2026-09-15` beta on the Claude API, a request whose `tools` are all marked `defer_loading: true` is accepted only when it sends that header and `messages` holds a `tool_addition` block; otherwise it is a 400. You met both conditions, so it passed. In that configuration, though, the first tool defined by value (with its full definition inside the message) costs one full prompt cache miss.

The recommended arrangement is to keep at least one tool in `tools` that is not deferred. A tool search tool counts, so if you use one, leaving it non-deferred is enough.